Every night a stock photo agency sends thousands of keyword lists to the Claude API to be turned into captions, and the job should finish sooner. The engineer is testing several changes on an eval, one of which is packing more items into each request.

In a measured latency search, meaning many latency changes weighed against each other on an eval, total concurrency is chosen up front and stays fixed for the whole search. She doesn't raise or lower the number of parallel requests between stages.

Her packing idea falls under the exception. Where concurrency or items per request is itself the lever being tested, the measurement is the time for the whole job, run at production's concurrency. So for that change she times the full captioning job at the concurrency the nightly run uses.